"Buy credits" is the button in the Claude Console that purchases prepaid usage credits for the Claude API. It sits on the Billing page at platform.claude.com/spending/billing. To use it, log in to the Console with an Admin or Billing role, open the Billing page, click "Buy credits," enter the amount of credits to purchase and confirm. The purchased credits are available immediately.